**Letter to an engineer inheriting a self-hosted Claude Managed Agents cluster**

Welcome to the rotation. Here is what to know about our Kubernetes deployment of self-hosted Claude Managed Agents before you change anything.

Everything on the cluster came from two Helm charts in the release archive. Look in the namespace `cma-server` and you will find what the `cma-server` chart runs: two servers behind a Service. The same chart applies the database schema. Look in the namespace `cma` and you will find what `cma-sandboxes` runs: the dispatcher and the sandbox pods. The dispatcher polls the server for work and gives every session a sandbox pod of its own, and inside that pod a worker executes the agent's shell and file tools.

You will not find the database in either chart. It is our own PostgreSQL, which has to be version 16 or later and reachable from the cluster.

Before you ever restore that database, locate the encryption key. The server encrypts the credentials that it stores with this key, and a restored database needs it. We generated it with `openssl rand -base64 32`, and it lives as `CMA_STORE__CREDENTIALS_ENCRYPTION_KEY` in the Secret `cma-server-keys` in `cma-server`, next to `CMA_SERVER__API_KEY`, which came from `openssl rand -hex 32`. During the install we printed it with `echo "$ENCRYPTION_KEY"` and saved a copy outside the cluster.

Before you run `helm upgrade`, open `cma-server-values.yaml`, the server chart's values file. It sets `earlierNames: false` because ours was a new install, along with `image.registry`, `database.url`, and one `environments` entry with `name: default` and `namespace: cma`. It also has a top-level `release` line holding the version that tags our images, in the form `release: 1.2.3`. An install works without that line, but the chart then refuses any upgrade afterward, even a change to a single setting.